Finding a free slot in a schedule means reading the calendar, and that step needs permission. Adding an event is different, because it can be written through the iOS system UI with no permission granted. A search for nearby restaurants needs permission once the user's location is required (Team and Enterprise plan members currently lack the location tool), and adding to a grocery list prompts for access to reminder lists. These are the feature-by-feature permission rules for Calendar, Location and Maps, and Reminders in Claude for iOS.